Position is lost for instructions sent to Claude through Anthropic's OpenAI SDK compatibility layer. The OpenAI API permits `system` and `developer` messages throughout a conversation, yet the layer gathers all of them into one string, with one newline character (`\n`) separating each from the next. That string becomes the top-level `system` field and precedes all messages. The text in `content` survives in full, while any `name` on those two roles has no effect. This behavior is called system/developer message hoisting.